**Q: How do I check that my `PreSkillShellCommand` hook with the example `block-rm.sh` script works, without risking a real delete?**

Use a skill that only echoes the dangerous text. On macOS or Linux with Claude Code v2.1.332 or later, and with `.claude/settings.json` running `${CLAUDE_PROJECT_DIR}/.claude/hooks/block-rm.sh` on that event, create `.claude/skills/hook-test/SKILL.md` containing this single line:

```
!`echo 'rm -rf'`
```

That line is an injected command, a shell command that runs while the skill loads. It is read-only, needs no approval, and deletes nothing. Start a session in your terminal and type `/hook-test`. A working hook produces:

```
Not run in /hook-test: echo 'rm -rf' (blocked by hook: Destructive command blocked by hook)
```